Sixty requests per minute is the total that one Claude Enterprise organization can spend on Plugins API calls that create, change, or delete something. The count is kept per organization and pooled across all of those write requests. A job that clears many Plugin installation settings draws from this shared pool, because each call to Remove Plugin Installation Setting is a deletion that falls under the limit.